**My tests pass when I run them myself, yet the `/goal` evaluator says the condition isn't met. Doesn't it run the tests?**

It doesn't. The evaluator behind Claude Code's `/goal` command calls no tools, so it can't execute a test suite or open a file. Its only evidence is what Claude has already surfaced in the conversation. Take this goal:

```text
/goal all tests in test/auth pass and the lint step is clean
```

To judge it met, the evaluator needs the test and lint results to appear in the conversation. A run in your own terminal is invisible to it, so have Claude run the checks and show the output in the session.